Cancelling slow work sometimes requires two results in one message. With async tools on the Claude Messages API, Claude can call `wait` when it has nothing else to do until a running tool reports back, and the application may leave that call open. If the user cancels at this point and the last response in `messages` still has a `tool_use` block without a result, writing the `failed` result for the slow call isn't enough. The open block is answered in that same message. For the held wait call, the recommended reply is `A result arrived.`